**Q: I heard that Assembled moved to Claude in about 20 minutes because a competitor went down. That sounds too fast. Is it true?**

Yes, that matches Anthropic's case study of Assembled, the support operations platform behind Assembled Assist. Assembled switched to Claude in 20 minutes during a critical competitor outage, when it needed to keep service running for its enterprise customers. Co-founder John Wang described the move of the company's large language model (LLM) work this way: "We moved all LLM workflows over to Claude in real time, which was huge for us because we could ride out a five to six hour outage without disrupting our customers."